**Q: Surely web access on self-hosted Claude Managed Agents is a single flag? Or is there prep work?**

The flag is step three of four:

1. Verify that your inference provider supports the web tools you need (`web_search`, `web_fetch`).
2. If a model gateway is in use, get its owner's confirmation that both tool definitions are forwarded unchanged to a provider that runs them. A rejection makes every turn fail for agents with the default toolset.
3. Add the setting to your settings file:

```yaml
web_tools:
  enabled: true
```

4. Apply the change.

Once this is done, text from a session can travel in search queries to the provider's search service, and in fetched URLs to the sites that agents read.